**Q: Could someone post a compact Python skeleton for one full tool exchange with Claude, question to final text?**

It takes two calls with your function between them. This Anthropic Python SDK sketch assumes `client` is `anthropic.Anthropic()`, `tools` defines `get_weather` with an `input_schema`, and `messages` holds the user's question.

```python
choice = {"type": "auto", "disable_parallel_tool_use": True}
response = client.messages.create(
    model="claude-opus-5-6", max_tokens=1024,
    tools=tools, tool_choice=choice, messages=messages,
)
tool_use = next(b for b in response.content if b.type == "tool_use")
weather = "15 degrees Celsius, partly cloudy"  # run your lookup here
messages += [
    {"role": "assistant", "content": response.content},
    {"role": "user", "content": [
        {"type": "tool_result", "tool_use_id": tool_use.id, "content": weather}
    ]},
]
followup = client.messages.create(
    model="claude-opus-5-6", max_tokens=1024,
    tools=tools, tool_choice=choice, messages=messages,
)
print(next(b for b in followup.content if b.type == "text").text)
```

The first call yields the `tool_use` block, Claude's request to run the tool. The second repeats the same tools, adds the assistant content and `tool_result`, and returns the answer in a `text` block. The `tool_choice` setting asks for at most one tool call per turn.